**Q: I'm new to this and designing a table to mirror my Claude API file list. What core fields does each file have, and how long can they get?**

Each metadata object in the `data` array of List Files (`GET /v1/files`), part of the Claude API's beta Files API, contains these fields. `type` is always `"file"`. `id` is a unique identifier such as `file_011CNha8iCJcU1wXNR6q4V8w`; its format and length may change over time, so avoid a fixed-width column or strict pattern check. `created_at` is an RFC 3339 datetime string, such as `2025-04-15T18:37:24.100435Z`. `filename` is the original name of the uploaded file, 1 to 500 characters long. `mime_type` runs from 1 to 255 characters, for example `application/pdf`. `size_bytes` is the size in bytes, never below 0. The optional `downloadable`, `expires_at` and `scope` fields can appear as well.